An organization with 35 non-archived workspaces besides the default one gets 35 lines from the Python loop below, although the call asks for 10. The Anthropic Python SDK keeps requesting pages from the Claude Platform Admin API until none remain, using Admin API credentials from the environment. Archived workspaces are skipped because of `include_archived=False`. The number 10 only controls page size, which is the job of `limit` on `client.organization.workspaces.list`.

```python
import anthropic

client = anthropic.Anthropic()

workspaces = client.organization.workspaces.list(limit=10, include_archived=False)
for workspace in workspaces:
    print(f"{workspace.id}: {workspace.name}")
```